**Where did the virtual pet in Claude Code go?**

*A coworker told me that typing `/buddy` in Claude Code gives you a little pet next to where you type. I want one! Do I need to turn on a setting first?*

No setting will help, because `/buddy` has been removed from Claude Code. Your coworker is remembering something real: through January 3, 2027 UTC, the command hatched a virtual pet that sat beside the message box. That period has ended. To see the commands you can use in your session, type `/` at the prompt, or type `/` followed by a few letters to filter the list.